In a warehouse inventory assistant, a nightly stock recount streams its findings to Claude as it goes. The last batch of numbers went out a moment before the recount ended, so nothing new is left to say. The developer closed the call with an empty result, and Claude kept waiting for more.

The recount is an async tool call on the Claude API. Its last output was carried by a running result, a `tool_result` with `"status": "running"`. The API does accept a `completed` result without `content`, but Claude might respond by calling the `wait` tool in expectation of further output.

End the call with a final result that has short `content`:

```json
{
  "type": "tool_result",
  "tool_use_id": "toolu_01",
  "content": "Job 12 has finished.",
  "status": "completed"
}
```

The earlier numbers don't need repeating, since a brief sentence is enough to close the call.